**Our Google Cloud project is linked. Is accepting the ZDR terms risky for it?**

*We use Claude Models on Google Cloud (Google managed), and one project carries traffic for all of our customers. Only some of them qualify for zero data retention (ZDR).*

Pause before accepting. On the Google-managed offering, accepting the terms for end-customer ZDR can also give ZDR to a whole linked Google Cloud project. On the models those terms cover, you may offer ZDR only to eligible business customers, and requests from the others need standard data retention, so a mixed project deserves attention first. Read the guidance titled "Keep ZDR off a Google Cloud project", and contact your Anthropic account team before accepting, as on any cloud platform, because they might need to set up access.